**Is there a name for the bug where my eval blames Claude for things my own runner did? Our numbers include time spent waiting on retries and zeros from a broken tool.**

The term is **conflation**, and it is the central failure mode of an eval harness, the code around the model call. It happens whenever a non-model artifact lands in the same column as a genuine model result. Typical artifacts are an infra error, a truncated response, a broken tool and a retry delay, so both of your examples qualify. Once they share a column with real results, the eval attributes to the model something that belongs to the plumbing. Audit the harness by following each kind of artifact and seeing which column it reaches.